Chess coaches use a Claude-based tool that annotates games and saves them as move-list files. The developer wants eval reviewers to step through the moves on a board, but the report offers only a download chip for each game.

The full viewer of the `/claude-api hillclimb` workflow displays `image`, `svg`, `html`, `pdf`, `json` and `text` attachments in place, and anything else becomes a download chip. When a flow needs something the prebuilt viewer doesn't cover, the component to edit is `ArtifactView`, followed by a rebuild:

```text
edit:    report/frontend/atoms.jsx   (ArtifactView)
rebuild: frontend/scripts/build.sh
```

One obstacle comes first: these frontend sources are not extracted with the claude-api skill, so he shouldn't expect to find them among the skill's extracted files. The change also concerns the full viewer alone, since the lite report renders no attachments and only links each trace file.